Priya runs a small bakery and codes on weekends. She pays for a Claude Max subscription and wants her ordering website to answer customer questions with Claude, but she assumed she'd have to fund all of that experimenting separately.

Her plan already includes something for this: monthly API credits for the Claude Platform. Max, Ultra, and Team plans come with these credits, and their purpose is building Claude into your own apps and agents with the Claude API. Discounted Team plans qualify too. Priya's ordering assistant is that kind of project.

Her brother, who is on Pro, wouldn't get the same benefit, because Free, Pro, and Enterprise plans aren't eligible. To start receiving the credits, Priya links a Claude Console organization to her Max plan from Settings > Billing on claude.ai.